**One format in, another format out**

Traffic between Anthropic and an organization's AI security server flows in two directions, and each direction has its own defined shape. Inbound, the server gets the content chosen for checking, by default prompts and tool calls. Outbound, it returns its ruling of allow or deny, which arrives before Claude processes that content. Inference hooks call the inbound shape the request schema and the outbound shape the verdict schema. Both matter only to Claude Enterprise organizations, because no other organizations can use Inference hooks.